The audit checklist of Anthropic's eval-audit-and-sweep skill has a step called "Spot-check the failures." Claude samples a handful of predictions that the eval's grader marked wrong and reads them. If more than roughly one in ten sampled failures look like grader errors, the checklist says to fix the grader before any sweep, which is a run of the eval across models and inference parameters. Otherwise the sweep partly measures which model happens to match the grader's blind spots.